Links are a reason Code Review in Claude Code may leave out a `REVIEW.md` instruction file. An excess of links, an unparseable link, or a link to something the pull request changes can each cause a skip of the root file or of a stated number of subdirectory files. All three causes need checking in the skipped file, and when it is the root `REVIEW.md`, also in the files it includes. The **Claude Code Review** check run reports this with the words "they link to a file this pull request modifies, or carry more links than the review checks".